Orders at an online store have dipped, and its lone developer suspects something in the purchase flow but cannot tell where. With Pendo's Novus, setup has two steps, according to Pendo's Chief AI Officer Zain Lakhani: the user links their codebase on GitHub and installs a Novus snippet that detects clicks and records session replays. Novus then surfaces insights continuously. Lakhani's example message reads: "We noticed a drop in this funnel from checkout to order confirmation. There are a bunch of flags. Here's a PR." The PR, a pull request proposing the code change, is generated by Claude Managed Agents, Anthropic's suite of APIs for cloud-hosted agents on which Novus runs.